**Alerting when a user hits the token limit**

To learn from your OpenTelemetry collector that someone has used up the token limit you configured for Claude Desktop on third-party (3P), watch the desktop application's own stream, `claude-desktop`. From version 20.12914.0, a record there reports three values: how many tokens were counted, what the limit is, and how many minutes remain before it resets. Repeats within one window are possible, since a restart of the app can trigger another send. Build the alert on distinct users rather than on event totals. The event's name is `custom3p_token_limit_reached`.